**A Claude Code run that carried on without one of your settings**

When Claude Code finishes a run without prompting you but a setting had no effect, a broken settings file may have been passed over. Look at stderr first: under the default `text` output format it names the settings that failed to load and the entries that were skipped. `claude doctor`, run later from the terminal, shows what was dropped. Skipping broken user, project, or local files or values with no dialog, unless a managed settings document can't be parsed, is how Claude Code behaves in a `-p` run.